**So the Runpod plugin only executes commands, with no explanations included. Correct?**

Not quite. Running tasks is one part of the Runpod plugin in the Claude marketplace: it handles Runpod work on pods, serverless, templates and volumes using runpodctl and flash. The marketplace listing adds two further things on top of that, which it calls "conceptual guidance and worked golden paths." The plugin therefore includes explanatory material and worked paths alongside its task-running abilities. All of it comes within the same Anthropic-verified plugin that provides the official Runpod agent skills and MCP server.